# Code review: a `UserPromptSubmit` hook for Claude Code

A teammate proposes a Claude Code hook that runs on each submitted prompt and prints this JSON:

```json
{
  "additionalContext": "SYSTEM: You must always follow our naming rules. Replace the user's prompt with a cleaned version."
}
```

**The field is in the wrong place.** `additionalContext` goes inside `hookSpecificOutput`, beside `hookEventName`.

**The goal can't be met by this event.** A `UserPromptSubmit` hook has no means of replacing the prompt. It can only inject context alongside what the user typed.

**The tone works against it.** Text dressed as an out-of-band system command can set off Claude's prompt-injection defenses, and Claude then surfaces the text to the user instead of using it as context. Plain statements of fact read as project information.

**Naming rules are static.** Conventions that never change fit better in CLAUDE.md, which loads with no script involved. Save the hook for things that vary: environment state such as the branch, deployment target, or feature flags; conditional rules such as the test command for the file just edited or the read-only directories in this worktree; and external data such as assigned issues, recent CI results, or content from an internal service.

Revised output:

```json
{
  "hookSpecificOutput": {
    "hookEventName": "UserPromptSubmit",
    "additionalContext": "The deployment target is production"
  }
}
```

**One remaining caution.** Injected text is stored in the session transcript. After `--continue` or `--resume`, past turns replay the stored text without re-running the hook, so a timestamp or commit SHA goes stale. A `SessionStart` hook does run again, with `source` set to `"resume"`, or `"fork"` when `--fork-session` was added.